A product sold to customers on different clouds needs one way of sending Claude images that exists everywhere. Four platforms offer it with no added conditions: Microsoft Foundry, the Claude API, Claude Platform on AWS, and Claude Models on Google Cloud (Anthropic managed). Three more offer it with base64-only images and lower request size limits: Claude Models on Google Cloud (Google managed), Amazon Bedrock, and Amazon Bedrock (bedrock-runtime). The common route across all seven, for every Claude model, is vision through the Messages API.